Per-model `system` prompts and tool sets cause a prefix break on the Claude API even when each one is fixed. The break occurs whenever a model that runs the prefix check (the test that content before a `thinking` block is unchanged) reads blocks from another model that also runs it. Two cases pass. Blocks that carry no conversation record pass, as observed with Claude Opus 5's blocks. Blocks that the current model cannot read are never prefix-checked at all.